Getting the PubMed, bioRxiv, Clinical Trials, and ChEMBL connectors (links that let Claude use outside services) through Claude Science works differently by plan. Pro, Max, and Ultra users need two settings on, **Create and edit files** and **Use the internet while making files**, and Claude then connects the four as the plugin set is added. Team and Enterprise members can have them connected once an Owner turns that set on. The set is **Claude Science: Life sciences**.